**Q: I'm new to Zoom Contact Center apps, so bear with me. Am I right that my app can keep running even after the agent has moved on to a different engagement, and that this is why global state is risky?**

That's right. Agents in Zoom Contact Center can switch between active engagements, and your app instance may remain alive while the visible context changes. The Zoom plugin's guide "Contact Center App Lifecycle and Context Switching," in Anthropic's knowledge-work-plugins repository, describes the consequence: "If state is global rather than engagement-scoped, data corruption and agent frustration follow." Engagement-scoped state means data kept separately for each engagement. Because the same instance may serve one engagement and then another, a global store holds one engagement's data while a different one is on screen.